Anthropic's Opus checkpoint block, a system prompt addition that pushes an Opus executor to call the beta advisor tool (a consult with a stronger model) more often, produced mixed results in testing. A close variant raised pass rates by roughly 7 to 10 percentage points on tasks where Opus had been under-calling. It also caused over-calling on tasks whose first action needs no planning, so the net effect on a mixed workload was roughly flat. The tested variant lacked the Hard rule's read-only carve-out for commands such as `grep`, which was added after measurement.